A public library consortium builds cataloging agents on a self-hosted Claude Managed Agents server, and its employees sign in with Microsoft Entra ID. The administrator has drafted instructions for command-line sign-in using `http://127.0.0.1/callback` as the return address.

Entra ID calls for a different pair of settings, one for each side of terminal login. On the native application in Entra ID, the administrator registers the redirect URI `http://localhost/callback`. Each developer then adds `-listen localhost:0` to the `cma-server-admin login` command, which they run from the top of the extracted archive against the server's URL, such as `https://cma.example.com`.

The application's other properties are the same as with any provider: it has no client secret, and it uses the authorization code grant with PKCE. The instructions for developers should include the flag, since it goes with that redirect URI.